**How to connect Claude to a third-party remote MCP server**

This guide is for developers using the Claude API who have found a remote MCP server, meaning a server that a company has deployed to offer its tools over the MCP protocol, and who want to reach it through the MCP connector.

**Before starting: decide whether you trust the server.** Connect only to servers you trust. Read the server's security practices and its terms first, since this review belongs ahead of the connection and not after it.

**Step 1. Read the server's documentation.** Look up the material for the exact server you intend to use, not for remote MCP servers in general.

**Step 2. Get your credentials in order.** Confirm that you hold the authentication credentials needed for that server.

**Step 3. Follow the company's connection instructions.** These instructions are specific to the server, and they come from the company that deploys it.

The third step explains why this guide cannot hand you one recipe that finishes the job everywhere. Each company supplies the directions for its own server. If your application connects to servers from two companies, plan on going through all three steps twice, with a separate trust review, separate reading and each company's own instructions. For the Claude API side of the work, the feature to study is the MCP connector.